Anthropic performs no review of the plugin catalogs that outside authors publish for Claude Code, known as third-party marketplaces. Before adding one, learn two things: what a plugin is able to do on your computer, and how to examine a plugin ahead of installing it. Both topics are covered in the Claude Code docs page titled "Plugin security and trust", which should be read first.